The Code with Claude Code of Conduct, which Anthropic enforces at the 2026 conference, commits to a harassment-free and inclusive experience for everyone. The commitment holds regardless of gender, gender identity or expression, age, sexual orientation, disability or accessibility needs, physical appearance or body size, race, ethnicity, national origin, native language, religion or lack thereof, technology choices or professional background, career stage or level of experience, or any other personal characteristic. It also states that sexual language and imagery are not appropriate in any conference context, including talks, workshops, social events and associated online channels.